Grace runs a hosted ticketing service that clients reach over the network at a URL ending in `v2.1`. With no package to copy a number from, she is unsure what release number to give its listing. The MCP Registry, currently in preview, has guidance for this kind of remote Model Context Protocol (MCP) server: when the server has an API version, the `version` in `server.json` should align with it.

```json
{
  "version": "2.1.0",
  "remotes": [
    {
      "type": "streamable-http",
      "url": "https://api.myservice.com/mcp/v2.1"
    }
  ]
}
```

The `remotes` entry gives the type `streamable-http` and the address, and API version `v2.1` is expressed as the semantic version `2.1.0`. This advice applies only to remote servers that actually have an API version.